**What the judge accepted in the Claude Cookbook RAG guide**

The judge in the recorded end-to-end evaluation of the Claude Cookbook guide "Retrieval augmented generation" (July 2, 2024) was Claude 3.5 Sonnet. It compared each Generated Answer from the retrieval augmented generation system with a reference Correct Answer. It marked an answer correct when the core substance of the reference was preserved. Different wording, different formatting such as bullet points in place of prose, and extra detail were all tolerated, on two conditions: nothing contradicted the reference, and no critical information was missing.